**Finding the largest size that meets two limits (Python)**

A candidate size is acceptable to Claude when both sides, rounded up to multiples of 28, stay within the edge limit and the number of 28×28 patches stays within the token budget. The largest acceptable size can be located by halving a range along the long edge, from 1 up to the full width. Portrait images are flipped to landscape, solved, and flipped back. Anthropic's `resized_size` does this and reports pre-padding dimensions; pass `max_edge=2576, max_tokens=4784` for high-resolution-tier models.

```python
import math

def count_image_tokens(width, height):
    return math.ceil(width / 28) * math.ceil(height / 28)

def resized_size(width, height, max_edge=1568, max_tokens=1568):
    def fits(w, h):
        return (
            math.ceil(w / 28) * 28 <= max_edge
            and math.ceil(h / 28) * 28 <= max_edge
            and count_image_tokens(w, h) <= max_tokens
        )

    if fits(width, height):
        return (width, height)
    if height > width:
        resized_h, resized_w = resized_size(height, width, max_edge, max_tokens)
        return (resized_w, resized_h)

    aspect_ratio = width / height
    lo, hi = 1, width
    while lo + 1 < hi:
        mid = (lo + hi) // 2
        if fits(mid, max(round(mid / aspect_ratio), 1)):
            lo = mid
        else:
            hi = mid
    return (lo, max(round(lo / aspect_ratio), 1))
```